**Q: My client can't connect to my MCP server and I've been changing things at random for an hour. Is there a sensible checklist?**

There is one for Model Context Protocol version `2026-07-28`, with five steps:

1. Check the client logs.
2. Verify that the server process is running.
3. Test the server standalone with the MCP Inspector, the interactive testing UI.
4. Verify protocol compatibility by calling `server/discover`, which shows the protocol versions the server supports.
5. Check the `_meta` fields sent with each request. `io.modelcontextprotocol/protocolVersion` and `io.modelcontextprotocol/clientCapabilities` are required, and clients should also include `io.modelcontextprotocol/clientInfo`.

For the last step, inspect the request's `_meta` together with the `server/discover` response to verify that both client and server declared what you expect.